An outdated or absent CLI is the first thing to rule out before defining Claude Managed Agents resources as files. Anything older than 2.18.0 in the output of `ant --version` calls for an upgrade, offered to the user rather than run unasked. If the user declines or installation is impossible, a one-time SDK script calls `environments.create()` and `agents.create()` in that order and keeps the IDs. Sign-in varies: Claude Platform on AWS uses `AWS_REGION` and `ANTHROPIC_AWS_WORKSPACE_ID`, and Claude Models on Google Cloud (Anthropic managed) uses the latest `ant` with its own setup, both instead of `ant auth login`.